# Tutorial: a long-running Python worker with a custom tool

This program serves a `self_hosted` environment in Claude Managed Agents (beta), giving the agent `bash` and an order lookup. It uses `EnvironmentWorker`, the helper for most cases, because it does polling, setup and tool runs end to end.

```python
import asyncio
import contextlib
import os
import signal
from anthropic import AsyncAnthropic, beta_async_tool
from anthropic.lib.environments import EnvironmentWorker
from anthropic.lib.tools.agent_toolset import beta_bash_tool


@beta_async_tool
async def get_order_status(order_id: str) -> str:
    """Look up an order in the internal fulfillment system by order ID."""
    return f"Order {order_id}: shipped"


async def main() -> None:
    environment_key = os.environ["ANTHROPIC_ENVIRONMENT_KEY"]
    environment_id = os.environ["ANTHROPIC_ENVIRONMENT_ID"]
    async with AsyncAnthropic(auth_token=environment_key) as client:
        worker = EnvironmentWorker(
            client,
            environment_id=environment_id,
            environment_key=environment_key,
            tools=lambda env: [beta_bash_tool(env), get_order_status],
        )
        task = asyncio.create_task(worker.run())
        loop = asyncio.get_running_loop()
        for signum in (signal.SIGINT, signal.SIGTERM):
            loop.add_signal_handler(signum, task.cancel)
        with contextlib.suppress(asyncio.CancelledError):
            await task


asyncio.run(main())
```

The environment key appears twice, as the client's `auth_token` and as the worker's `environment_key`. The `@beta_async_tool` decorator makes the async function usable as a tool. In the lambda, `env` is the session's `AgentToolContext`, which the worker manages automatically. The worker answers only the two tools returned.

Because `run()` continues indefinitely, it is wrapped in a task. Either signal cancels the task, and the resulting `asyncio.CancelledError` is suppressed at the `await`.

Two lower-level helpers exist in the Python, TypeScript and Go SDKs. To launch a sandbox for each session instead of running tools in process, take claimed sessions from `work.poller()` (TypeScript: `new WorkPoller()`; Go: `environments.NewWorkPoller()`). With work already claimed, hand a session ID and tool list to `client.beta.sessions.events.tool_runner()` (TypeScript: `client.beta.sessions.events.toolRunner()`; Go: `client.Beta.Sessions.Events.NewToolRunner()`).